**Decision Guide: Is Linked Billing Right for Your Organization?**

The Claude-powered partner products on Claude Marketplace's "Agents and products" page can be paid for through a Claude Marketplace purchase or through linked billing, a beta option in which Anthropic bills you directly for the Claude usage inside a supporting product. These questions help sort out whether linked billing fits.

**What do you want your Anthropic commitment to cover?** If the answer is the partner's product, that is a Marketplace purchase. If the answer is the Claude usage within the product, that is linked billing, and any subscription the product charges will be billed separately.

**Who bills you for Claude today?** Linked billing needs a Claude Platform organization billed directly by Anthropic. It is unavailable if your organization is billed through a cloud provider, and it is unavailable on the Pro, Max, Ultra, Team, and Enterprise subscription plans.

**Does this usage need HIPAA, FERPA, or customer-managed encryption key (CMEK) coverage?** If it does, Anthropic's guidance is not to link.

**Do you rely on your own data retention settings?** They will not apply to linked usage, and that includes zero data retention, because the requests run in the partner's organization.

**Do you have a commitment at all?** Linked billing does not require one. Usage is billed to your Claude Platform organization under your existing terms, against a commitment or as pay as you go. Some promotional credits cannot be used.